The `commit.md` slash command for Claude Code, found in `.claude/commands/` of the claude-agent-sdk-python repository, ends with a part headed "Your task". It tells Claude to create a single git commit based on the changes shown earlier in the file. Claude is reminded that it can call multiple tools in a single response and is instructed to "Stage and create the commit using a single message." Using other tools, doing anything else, or sending text besides those tool calls is ruled out.